A portfolio manager questions a 72.4% gross margin on a company profile and asks her associate to show where it came from. The associate needs the formula and the inputs, not only the answer.

The tear-sheet skill in the S&P Global plugin (anthropics/financial-services repository) has Claude record exactly that. In Step 3b, derived-metric results are written to `/tmp/tear-sheet/calculations.csv` with the columns `metric,value,formula,components`. Each row holds the metric's name, its result, the formula applied and the numbers fed into it. The skill's example rows look like this:

```
metric,value,formula,components
gross_margin_fy2024,72.4%,gross_profit/revenue,"9524/13159"
revenue_growth_fy2024,12.3%,(current-prior)/prior,"13159/11716"
net_debt_fy2024,2150,total_debt-cash,"4200-2050"
```

In the example, the associate can read the 72.4% as gross profit of 9524 divided by revenue of 13159.